For team messaging, the finance and accounting plugin in Anthropic's knowledge-work-plugins repository comes with a Slack server. An organization that works in Microsoft Teams will find that product in the "Other options" column of `finance/CONNECTORS.md` rather than among the included servers. Both products belong to the same connector category, chat, which the plugin's files refer to without naming a product by using the placeholder `~~chat`.